**Calling `AnthropicCredentials.Resolve(profile: "name")` in C# on a box where `ANTHROPIC_AUTH_TOKEN` is exported. Do I get the profile or the token?**

You get the profile. In the Anthropic C# SDK v13, `AnthropicCredentials.Resolve(profile: "name")` returns that profile's credentials when `ANTHROPIC_API_KEY` or `ANTHROPIC_AUTH_TOKEN` is set, so there's no need to clear those variables beforehand. The client follows the same principle: give it a credential in code, through `ApiKey`, `AuthToken` or `ClientOptions.Credentials`, and it uses that one, reading no credential environment variable and no profile on disk. The environment is searched only when your code passes no credential at all.